An output shape, structured outputs and dropping commentary between tool calls are the first levers when long visible output dominates latency on the Claude API. All three shorten what Claude writes. Faster output comes afterward, either through fast mode, which costs more, or through a change of model. A shape can remove content the task needs, and in an agent, shorter replies alter what happens next.